Collecting an agent's deliverables is the developer's own job when Claude Managed Agents (beta) tools execute on the developer's infrastructure. The approach is to choose a folder beneath the working directory, state its full path in the system prompt so that the agent saves results there, and then pick the files up. This is necessary in `self_hosted` environments, since `/mnt/session/outputs/` does not exist in them and their worker uploads no deliverables.